**Same constructor syntax, different results**

While reviewing a teammate's pull request, Kwame sees two values built the same way, a class name followed by keyword arguments. One is read with a dot and the other with square brackets, and he is about to flag this as inconsistent style.

The code is correct for the Python Agent SDK. The `ClassName(field=value)` call syntax works for both kinds of SDK types, `@dataclass` classes and `TypedDict` classes, so the constructor line doesn't reveal which kind is in use. Only dataclasses, such as `ClaudeAgentOptions`, `AgentDefinition` or `TextBlock`, produce objects with attributes. A `TypedDict` such as `ThinkingConfigEnabled` or `McpStdioServerConfig` yields a plain dict, which must be read by key, as in `config["budget_tokens"]`.

```python
from claude_agent_sdk import ClaudeAgentOptions

options = ClaudeAgentOptions(permission_mode="acceptEdits")
print(options.permission_mode)  # dataclass: attribute access works
```